**Briefing: where text formatting lives in PowerPoint XML**

Text on a slide is formatted at three levels: the body, the paragraph and the run. The patterns below come from the PowerPoint XML Reference of the pitch-deck skill, which ships with the Pitch Agent plugin in anthropics/financial-services. That document says to add text boxes with python-pptx and to use its XML for targeted modifications.

**The container.** A shape counts as a text box when it has `<p:cNvSpPr txBox="1"/>`. The basic pattern gives it `prst="rect"` geometry and `<a:noFill/>`, then this body:

```xml
<p:txBody>
  <a:bodyPr wrap="square" rtlCol="0">
    <a:spAutoFit/>
  </a:bodyPr>
  <a:lstStyle/>
  <a:p>
    <a:r>
      <a:rPr lang="en-US" sz="1400" dirty="0"/>
      <a:t>Text content here</a:t>
    </a:r>
  </a:p>
</p:txBody>
```

Each `<a:p>` is a paragraph made of runs (`<a:r>`). A run has properties in `<a:rPr>` and its text in `<a:t>`.

**Body level.** For a label inside a shape, `<a:bodyPr rtlCol="0" anchor="ctr"/>` centers the text vertically.

**Paragraph level.** Horizontal centering is `<a:pPr algn="ctr"/>`. Bullets are also set here. Every checkmark bullet paragraph carries these properties, in which `&#252;` is the Wingdings checkmark:

```xml
<a:pPr marL="342900" indent="-342900">
  <a:buFont typeface="Wingdings" panose="05000000000000000000" pitchFamily="2" charset="2"/>
  <a:buChar char="&#252;"/>
</a:pPr>
```

**Run level.** Text color sits inside `<a:rPr>`. For a dark or colored background, the white text pattern places a solid fill there:

```xml
<a:r>
  <a:rPr lang="en-US" sz="1000" b="1" i="1" dirty="0">
    <a:solidFill>
      <a:srgbClr val="FFFFFF"/>
    </a:solidFill>
  </a:rPr>
  <a:t>White text on colored background</a:t>
</a:r>
```